**Marketplaces or plugins missing from an added directory**

If an extra directory's `extraKnownMarketplaces` entries aren't taking effect in Claude Code, or its `enabledPlugins` entries aren't taking effect in an interactive session, the directory's trust dialog may not have been accepted yet. The acceptance must be for that directory itself. Version 2.1.319, released November 6, 2026, added this requirement for directories supplied through the `--add-dir` flag.